**`claude-lock.json`: ignored in the quickstarts, committed elsewhere**

`claude-lock.json` is the file where `ant apply` records the IDs of the agent and environment that it creates for the assistant-ui × Claude Managed Agents quickstart, and the app reads those IDs from it. The anthropics/claude-quickstarts repository ignores the file, since every reader creates their own resources. For a project of one's own, the quickstart README gives the opposite advice: commit it.